**Avoiding repeated processing in an agent loop**

An agent loop on the Claude API that sends its tools, system prompt and conversation history again with each call makes the model work through all of that content before it can start producing tokens. Storing what has already been seen lets later calls skip that work, which can shorten time to first token (TTFT), the delay until the first bit of response. Short tasks with small prompts leave little to skip, while longer ones with more turns gain more. The feature that provides this storage is prompt caching.